A developer automating a video editor reads only the first action from each Claude response and routes it by looking for a tool named "computer". Nothing matches, and later actions in the response go unhandled.

With the computer use tool's `computer_toolset_20260801` version, the `name` of each `tool_use` block is the member tool, such as `left_click`, and a separate field, `"toolset_name": "computer"`, marks the toolset. Claude often sends several such blocks in one turn, called a batch action. A click block from Claude Opus 5.6 might look like this, followed by a `screenshot` block:

```json
{
  "type": "tool_use",
  "id": "toolu_01WkoTUvSHDzTBu2xnGk8Ep8",
  "name": "left_click",
  "toolset_name": "computer",
  "input": { "coordinate": [512, 742] }
}
```

The handler should recognize these calls by `toolset_name`, dispatch on `name`, run all blocks in order, and return one `tool_result` for each.